# Field guide: what to look for in a printed code execution response

After a Messages API call that includes the Claude API's code execution tool (here `code_execution_20250825` on `claude-opus-5-6`), the quickest way to see everything in the Python SDK is one line:

```python
print(response.to_json())
```

Five things are worth spotting in the output.

**`server_tool_use` blocks.** Each one holds a command that Claude ran in the sandbox.

**Tool result blocks.** They are interleaved with the commands. The API has already executed each command server-side and shown Claude the outcome during the same request, so these blocks are a record to read. They call for no `tool_result` reply from your code.

**Claude's text.** It follows the commands and their results.

**The `container` object.** It sits at the top level of the response rather than inside the content list. Passing its `id` back on a later request reuses that sandbox, and leaving it out starts a new one.

**`file_id` values.** When Claude saves files to its output directory, their IDs are nested two levels into a Bash result:

```python
ids = [
    block.file_id
    for item in response.content
    if item.type == "bash_code_execution_tool_result"
    and item.content.type == "bash_code_execution_result"
    for block in item.content.content
]
```

Each ID can then be downloaded with the Files API.

**An unusual sighting: a command with no result.** This happens when Claude calls one of your client tools, the kind your application runs itself, alongside code execution. The API returns the code execution call on its own. Run your client tools, send their `tool_result` blocks back, and look for the delayed result in a later response.